**How "limited instructions" is defined**

"Limited instructions" is a term in the test that classifies a Claude offering as promptable or non-promptable. It applies only when end customers (your own customers) click a button, pick an option, or supply content, and you alone write what Claude is told. The opposite, open-ended instructions, applies whenever end customers can type their own requests. Adding a system prompt in your product doesn't turn typed requests into limited instructions, and a limit counts toward non-promptable status only if your product enforces it.